Long figures like 2300000 keep crowding the tiles on a charity treasurer's donations dashboard, and she wants them shortened. The `/build-dashboard` skill in the data plugin of Anthropic's knowledge-work-plugins repository abbreviates large values in its `formatValue` helper:

```javascript
case 'currency':
    if (value >= 1e6) return `$${(value / 1e6).toFixed(1)}M`;
    if (value >= 1e3) return `$${(value / 1e3).toFixed(1)}K`;
    return `$${value.toFixed(0)}`;
```

At a million or more, the value gets one decimal and `M`, so 2300000 prints as `$2.3M`. From a thousand up, it gets one decimal and `K`, so 48200 becomes `$48.2K`. Smaller amounts print as `$` plus `toFixed(0)`, for example `$640`. The `'number'` format, useful for her donor counts, applies the same `M` and `K` thresholds without the dollar sign and uses `value.toLocaleString()` for values under 1e3. Currency output always begins with `$`.